**Lesson: federating an existing identity system to the Claude API**

Many organizations already run a system that gives identities to software as well as to people. Workload Identity Federation (WIF) lets the Claude API accept those identities. A workload is a program such as a batch job or a backend service, and an identity provider is the system that vouches for it by issuing a signed token. Under WIF the organization's own provider issues the workload's identity token, and that token is short-lived. Anthropic does not issue it. Anthropic validates it when the workload presents it.

Several kinds of provider can fill this role. SPIFFE, the CNCF standard for workload identity, is one, either through its open-source reference implementation SPIRE or through another implementation that emits OIDC-compatible JWT-SVIDs. Self-managed Kubernetes clusters are another. Okta is a third: a company that manages its service applications in Okta can federate those service application identities, so they authenticate to the Claude API through WIF.

The SPIFFE case shows what federation involves in practice. A JWT-SVID is an ordinary signed JSON Web Token whose `sub` claim is the workload's SPIFFE ID, a URI of the form `spiffe://<trust-domain>/<path>`. The operator registers a federation issuer, writes a federation rule that matches the SPIFFE ID, and has the workload present its JWT-SVID to Anthropic's token-exchange endpoint. A successful exchange returns an `access_token` that starts with `sk-ant-oat01-`.

One SPIFFE detail is easy to miss. Anthropic requires the `iss` and `iat` claims, and the JWT-SVID spec mandates neither. SPIRE sets `iat` automatically and takes `iss` from the `jwt_issuer` server setting. Any other SPIFFE implementation has to be configured to populate both.